**Getting Claude into a small Slack conversation**

A product marketer named Tomás is about to message two engineers in Slack about a pricing page change. He wants Claude to write the checklist where all three of them can see it, but he isn't sure how to bring Claude in.

With Claude Tag, he uses a group DM, which is a Slack direct message among several people. He adds Claude as one of the people when he starts the group DM. Then he mentions `@Claude` with his request:

```text
@Claude draft a rollout checklist for the pricing page change.
```

Claude replies in a thread under that message.

One condition carries over from channels. An admin decides who can use Claude, and that choice covers group DMs as well as channels, so moving the conversation into a group DM does not get around a restriction.